**Q: First time trying ultrareview. Where do the results show up, and what do they look like?**

They come back to the Claude Code session you launched from. When an ultrareview (the research-preview cloud review started with `/code-review ultra`) finishes, Claude Code shows the findings as a notification in that session. These are verified findings, meaning each one was independently reproduced and verified before being reported. Every finding includes the file location and an explanation of the issue. With both pieces already in the conversation, you can ask Claude to fix a finding directly instead of copying details around yourself.